**Writing error handling for downloads from Claude's Files API. Sometimes I see 400, sometimes 404. How should I tell the cases apart?**

On `GET /v1/files/{file_id}/content`, the two codes correspond to two different causes. A 400 error is what you get when the file is one you uploaded yourself, because only files created by skills or the code execution tool can be downloaded. Those files show `"downloadable": true` in their metadata. A 404 error is what you get when the file has reached `expires_at`, the expiration timestamp that results from the `expires_in_seconds` upload field. To confirm expiry, read the metadata with `GET /v1/files/{file_id}`, which remains available for up to 30 days after expiration and shows `expires_at` in the past.